**From one total per user to a total per user and product (Python)**

A Claude Enterprise script using the legacy per-user report gets one amount for each user:

```python
rows = client.beta.organization.analytics.user_cost_report.list(
    starting_at="2026-08-01T00:00:00Z",
    ending_at="2026-09-01T00:00:00Z",
    limit=100,
)
for row in rows:
    if row.actor.type == "user_actor":
        print(row.actor.user_id, row.amount)
```

To see which product the money went to, filter to user actors and group by both actor and product. The actor moves under `row.group` and needs a `None` check, and the amount moves under `row.cost`. The call is `cost.list` in the beta Usage and Cost Analytics API:

```python
rows = client.beta.organization.analytics.cost.list(
    starting_at="2026-08-01T00:00:00Z",
    ending_at="2026-09-01T00:00:00Z",
    actor_types=["user_actor"],
    group_by=["actor", "product"],
    limit=100,
)
for row in rows:
    actor = row.group.actor
    if actor is not None and actor.type == "user_actor":
        print(actor.user_id, row.group.product, row.cost.amount)
```